An architecture firm hosts a Claude Enterprise MCP tunnel on Docker Compose with its own certificate authority (CA) and key. The administrator has new CA files ready and no copy of the old certificate anywhere else.

The install command overwrites the old CA's files in `data/own-ca/` before running setup. Before the first run only, he reads the old certificate with `sudo cat data/own-ca/ca.crt` and stores it in his secrets manager with the old `ca.key`. Both stay there until the old CA is revoked, because going back requires them.

He then runs this from the deployment directory, on the first host if hosts were added, replacing `/path/to` with the new CA's directory:

```bash
sudo install -m 0400 -o 65532 -g 65532 /path/to/ca.crt /path/to/ca.key data/own-ca/ &&
  docker compose run --rm -T setup
```